The system cards for Claude Opus 4.8, Claude Opus 4.7, Claude Opus 4.6, Claude Opus 4.5 and Claude Opus 4.1 are individual documents, each holding detailed documentation for one Opus version. Their URLs follow one pattern, with a hyphen in place of the dot in the version number. The Claude Opus 4.8 System Card, for instance, is at https://www.anthropic.com/claude-opus-4-8-system-card, and the Claude Opus 4.1 System Card is at https://www.anthropic.com/claude-opus-4-1-system-card.